An engineering director, Tomás, has been asked by two developers for permission to try Anthropic's coding tool. Before he answers, he wants a one-line explanation of what kind of thing it is and where it does its work, because he pictures only a chat window in a browser.

Anthropic's webinar "Claude Code: Foundations" gives that line. It describes Claude Code as "the agentic coding tool that lives in your terminal and your repo." The description names two places: the developer's terminal, where commands are typed, and the repository, where the project's code is kept. The word "agentic" refers to a tool that carries out tasks in steps. The webinar demonstrates this by installing the command-line interface (CLI), pointing it at a real repo and working on a live bug.